**Q: Commands vs. agents in a Claude Code plugin: what triggers each?**

A user triggers a command, while an arriving task triggers agent selection. The component-patterns reference in the plugin-structure skill of Anthropic's plugin-dev plugin covers both under the activation phase, its term for what happens when components are used.

For a command, the user types a slash command, Claude Code looks it up, and Claude Code executes it. For an agent, a task arrives, Claude Code evaluates the agents' capabilities, and it selects an agent.

Activation is distinct from the discovery phase at startup, in which Claude Code finds, parses and registers a plugin's components so that they are available.